A support-tooling engineer, Tomás, opens the event stream of his ticket-triage agent. At the moment the agent asked a bigger model for guidance, he finds no words, only a small placeholder. He then looks at the events of the consultation's own thread, hoping the text survives there, and finds placeholders again.

This is redacted delivery in Claude Managed Agents (beta header `managed-agents-2026-04-01`). His agent uses an advisor, a stronger model listed in the `multiagent` roster that the primary thread consults mid-turn on a short-lived advisor thread. When Anthropic's policy withholds that advisor model's output, the event that delivers the advice carries these blocks instead of text:

```json
[{"type": "redacted"}]
```

The advisor thread's own `agent.message` events are placeholders too, so reading them does not recover the text. Tomás is seeing expected behavior: the working model received the full advice, and only his view of it is withheld.